A platform architect looks after many interconnected services, and each team understands the risks of its own piece only. She is curious whether AI could one day connect those separate views. Uber's Chief Information Security Officer, Philip Martin, sketched such a future in an interview Anthropic published on October 13, 2026. He said he can imagine a world "in the not-too-distant future" where each service has an associated agent that understands that service very well. Those agents could talk to each other about the threat model, the same way the services might in production: "this is my threat model, this is where my data comes from." Martin predicted that this team-of-agents effect "will take us to the next level of efficacy." He offered the idea as something he could imagine ahead.